# Why a model change travels as one update in Claude Managed Agents

In Claude Managed Agents (beta), an agent definition holds the model, the system prompt and, optionally, an advisor, which is a second model that the agent consults. When the model changes, related changes to the prompt or the advisor go into the same request.

The request begins with an agent that has already been retrieved, because the update needs that agent's `id` and its current `version`. With the Python SDK:

```python
updated_agent = client.beta.agents.update(
    agent.id,
    version=agent.version,
    model={
        "id": "claude-opus-5-6",
        "effort": "medium",
        "inference_geo": "us",
    },
)
```

Here `model` is an object that carries the new model's ID together with every setting the developer chose. The effort level and the inference geo pin above are examples to change or remove. An update to a new model replaces the whole `model` value, so an agent that should stay in fast mode needs `"speed": "fast"` in the object, provided the new model supports fast mode.

The advisor shows most clearly why the changes are combined. After the update, the agent's model and the advisor's model must form a valid pair. If the existing advisor doesn't pair with the new model, a request that changes only `model` returns a 400 error, and the way through is to change the advisor's model in that same request.

How much of the advisor configuration to send depends on the type of the `multiagent` block on the retrieved agent. For the `multiagent_20261001` type, `type` and `advisor` are enough, and the agent keeps the block's remaining settings. A `coordinator` block has to be sent whole.

On Amazon Bedrock, parts of this procedure don't apply as written.